**Worked Example: Counting an Iteration and Replaying a Prompt**

Suppose a Claude Code plugin stores an `iteration:` field in the YAML frontmatter of `.claude/my-plugin.local.md` and a prompt in the markdown body beneath it. A bash script must raise the counter and hand the prompt back to Claude. The commands come from the parsing guide of the plugin-settings skill in the plugin-dev toolkit (Anthropic's claude-plugins-official repository).

First, the script isolates the frontmatter. Running sed with `-n` silences automatic output, the range runs from the first `---` to the second, and the block deletes the markers and prints what lies between them.

```bash
FILE=".claude/my-plugin.local.md"
FRONTMATTER=$(sed -n '/^---$/,/^---$/{ /^---$/d; p; }' "$FILE")
```

Next, it reads the counter and adds one.

```bash
CURRENT=$(echo "$FRONTMATTER" | grep '^iteration:' | sed 's/iteration: *//')
NEXT=$((CURRENT + 1))
```

The new value is written to a temp file, which then replaces the original. The guide says always to update settings with a temp file plus an atomic move, to prevent corruption.

```bash
TEMP_FILE="${FILE}.tmp.$$"
sed "s/^iteration: .*/iteration: $NEXT/" "$FILE" > "$TEMP_FILE"
mv "$TEMP_FILE" "$FILE"
```

Finally, awk counts and skips `---` lines and prints what follows the second one, a method that the guide says still works when the body itself contains `---`. The result becomes the `"reason"` in a JSON object whose `"decision"` is `"block"`.

```bash
PROMPT=$(awk '/^---$/{i++; next} i>=2' "$FILE")

jq -n --arg prompt "$PROMPT" '{
  "decision": "block",
  "reason": $prompt
}'
```

Building the object with `jq -n --arg` is safer for user content than splicing `$PROMPT` into an `echo` string.